A developer working on a code-review tool points it at a Claude Mythos model and gets a 404 `not_found_error` from the Claude API. The organization has a legacy zero data retention (Legacy ZDR) arrangement, and a colleague suggests switching retention on right away.

The colleague may be right about the cause. Some models require 30-day data retention, and when Legacy ZDR doesn't cover the model, the API normally answers with a 400 `invalid_request_error`. Claude Mythos models report that situation as a 404 instead.

A 404 has a second possible meaning, though: the organization may have no access to the model. The order of steps therefore matters. First ask the account team to confirm access. After that, turn on retention by calling from a workspace with 30-day retention enabled, a setting that covers that workspace's requests to every model.